An accounting software team already labels its internal tools by subject, such as "invoice review". The team is now writing Agent Skills for Claude, which are folders of instructions built around a `SKILL.md` file. One engineer has read that Skill names should end their verb in -ing and wonders whether the team's habit is ruled out.

It is not. The gerund form, as in `processing-pdfs`, is a suggestion, and Anthropic accepts two other styles for a Skill's `name` field. Noun phrases work, such as `pdf-processing` and `spreadsheet-analysis`. Action-oriented names also work, such as `process-pdfs` and `analyze-spreadsheets`.

The team can keep its noun style and write `name: invoice-review`. It should then use that style for every Skill in its collection, and stick to lowercase letters, numbers and hyphens.